Unified Claude is a version of the Claude experience that brings chat and Claude Cowork together in one conversation. Anthropic's changelog on claude.com announced that Unified Claude became generally available on Claude Team plans. The entry, titled "Unified Claude is now available on Team plans," lists Claude as the product and Team as the account type. The two modes it merges are ordinary chat with Claude and Claude Cowork, and under Unified Claude both happen inside the same conversation.